**I keep putting the model and messages in the wrong struct when starting Claude's tool runner in Go. How is it nested?**

There are two arguments and one level of wrapping. `client.Beta.Messages.NewToolRunner`, the beta tool runner in Anthropic's Go SDK, takes a `[]anthropic.BetaTool` slice first and an `anthropic.BetaToolRunnerParams` second. The model, `MaxTokens` and messages go inside its `BetaMessageNewParams` field. `RunToCompletion` then drives the tool loop to its end and returns the final message plus an error:

```go
runner := client.Beta.Messages.NewToolRunner(
	[]anthropic.BetaTool{searchDocuments},
	anthropic.BetaToolRunnerParams{
		BetaMessageNewParams: anthropic.BetaMessageNewParams{
			Model:     anthropic.ModelClaudeOpus5_6,
			MaxTokens: 1024,
			Messages: []anthropic.BetaMessageParam{
				anthropic.NewBetaUserMessage(anthropic.NewBetaTextBlock(
					"Search for information about the climate of San Francisco",
				)),
			},
		},
	},
)

finalMessage, err := runner.RunToCompletion(ctx)
if err != nil {
	log.Fatal(err)
}
```

`searchDocuments` is a tool created earlier with `toolrunner.NewBetaToolFromJSONSchema`.